Marcus, a new backend hire, has approvals for Claude Code scattered around: some in his personal `~/.claude/settings.json`, some in the team's `.claude/settings.json`, and one he passes at launch with `--allowedTools`. He believes that only one of these places wins, so he has been copying everything into a single file by hand.

The copying is unnecessary. By default, Claude Code combines the permission rules from every settings level and from command line arguments. Permission rules are the entries that pre-approve, deny, or require approval for specific actions, and his personal, project, and launch-time rules all count together.

One group is left out at first: allow rules that wait for workspace trust. The `permissions.allow` rules in a project's `.claude/settings.json` apply only after Marcus accepts the trust dialog for that folder. Where rules conflict, deny rules from any scope are evaluated before allow rules.